**Q: Is "ALWAYS" in capitals overkill in an Agent Skill template? When is that tone justified?**

It fits when the output has strict requirements, such as API responses or data formats. In that case the Skill introduces its output template with a firm line and spells out what each part holds:

````markdown
## Report structure

ALWAYS use this exact template structure:

```markdown
# [Analysis Title]

## Executive summary
[One-paragraph overview of key findings]

## Key findings
- Finding 1 with supporting data
- Finding 2 with supporting data
- Finding 3 with supporting data

## Recommendations
1. Specific actionable recommendation
2. Specific actionable recommendation
```
````

This report fixes the summary at one paragraph, pairs each finding with supporting data, and numbers the recommendations. Match strictness to your needs: where adaptation is useful, present the template as a flexible default instead.